Uploaded files, downloads and saved tool results used to be attached to a Claude Code conversation again after it was compacted. The November 30, 2026 release, Claude Code 2.1.333, ended that automatic re-attachment. Claude is instead able to re-read those items when a task calls for them. A user who notices that an earlier upload did not come back is seeing this change to compaction.